Upgrading the executor model in a request can invalidate its advisor. Take a Claude API request that runs `claude-haiku-4-5` as executor (the top-level `model`) with `claude-opus-4-7` as advisor (the `model` in the tool definition). That pair is valid, but switching the executor to `claude-opus-5-5` while keeping the same advisor is not, and the API answers with `400 invalid_request_error`. The rule at work in the beta advisor tool is that an advisor needs capability equal to or greater than its executor's.